**Q: I'm new to this area. What kinds of security products can plug into Claude through the Compliance API?**

Anthropic lists these categories for integrations built on the Claude Compliance API, the interface that gives security and compliance teams programmatic access to Claude conversation content and activity events:

- DLP (data loss prevention)
- SASE (secure access service edge)
- data security
- SIEM (security information and event management) and security operations
- identity
- eDiscovery
- AI security posture management
- AI observability and telemetry infrastructure

Anthropic's announcement, first published on May 21, 2026 and later updated, says that integrations are available from over 100 security and compliance providers across these categories.